`~/.srt-settings.json` is where you can put the configuration for the sandbox runtime, `@anthropic-ai/sandbox-runtime`, a beta research preview that isolates the whole Claude Code process. As an alternative, keep the configuration in another file and pass it with `--settings`. Prepare it before launching Claude Code through the runtime, because the defaults are strict: network access is denied, and writes are confined to a small set of built-in runtime paths.